**`setting_sources`: unset versus empty list (claude-agent-sdk 0.2 and later)**

`setting_sources` in the Python `ClaudeAgentOptions` class selects the filesystem settings that a Claude Agent SDK agent loads, and omitting it differs from passing an empty list. Since claude-agent-sdk 0.2, leaving it unset loads every source, including your personal `~/.claude` settings, just like interactive Claude Code. Passing `setting_sources=[]` runs the agent in isolation.

```python
from claude_agent_sdk import ClaudeAgentOptions

# Unset: every source is loaded, including ~/.claude
ClaudeAgentOptions(model="claude-opus-5-5")

# Empty list: isolated run
ClaudeAgentOptions(model="claude-opus-5-5", setting_sources=[])
```